**A user typed a follow-up while my Claude Managed Agents session sat at `requires_action` with two tool calls unanswered. Send it now or hold it?**

Send it now, if the session has async tools. That setting in Claude Managed Agents (beta) lets the agent keep working and respond to messages while its tool calls are open, so there is no reason to delay a message at `requires_action`, the idle state that lists calls waiting on you.

Also drop the idea that this state is a barrier that lifts only when every call has an answer. The thread can go `running` after you answer just one of the two calls, or with no input from you. The agent can respond before a call's result arrives, but other orders are also correct, so don't rely on that one.